**Q: A colleague left this schema in our Claude test suite with no comment. What is it proving, and what does it miss?**

```json
{"type": "object", "properties": {"next": {"$ref": "#"}}, "required": ["next"], "additionalProperties": false}
```

It forces `schema_enforcement_failed`, the stop reason that Claude structured outputs can use on models later than Claude 5.5 when a response doesn't match the schema. Each object has to contain another object, so no JSON can ever satisfy it. The coverage is narrow, though. Streamed or not, the response's `content` comes back empty or with only thinking. Your code for JSON that is cut short never runs in this test, and neither does your code for strict tool calls. Each run is billed like any other request. Recursive schemas aren't supported, so this one is for the test only.